**Limits of Anthropic's email contact for authorities and regulators**

Anthropic's designated point of contact for authorities and regulators is not a general inbox. The email address is reserved for government authorities and regulators seeking a point of contact, for official requests for information or documentation, and for governmental submissions to remove content. Inquiries that do not come from a government authority or regulator should not be sent there, because Anthropic directs other types of inquiries to separate mechanisms.